**Q: My employer mentioned Newfront's benefit assistant. I'm new to this, so what sort of things can I ask it, and do I have to wait for office hours?**

According to Anthropic's case study, Newfront's benefit assistant, which is powered by Claude, gives employees instant answers 24/7, so there is no waiting on HR emails or business hours. It covers questions about coverage limits, eligible expenses and life event changes. Gordon Wintrob, Newfront's co-founder and CTO, gave two examples along with his own account of how it treats personal topics: "Whether it's questions about prescription sunglasses coverage or help during a divorce, the assistant handles sensitive inquiries privately and accurately."